Coworkers sharing a Google Doc with you can see the edits Claude made, both in the file and in version history under your name, but your conversation stays hidden from them. You can lose sight of it too: another browser, a private window, cleared site data, or a duplicate from File, Make a copy all start without it. Both behaviors follow from how the beta Claude for Google Workspace extension keeps chat history, which is per file and in the browser.